**How to map AI use in your own field with Claude**

This exercise comes from "See how scientists are using AI," a 3-minute lesson in the Claude Academy course AI Fluency for Scientists (beta). Like most lessons in that course, which run from 2 to 7 minutes each, it is hands-on work in Claude.

The exercise covers idea generation, data gathering, data analysis and writing. In Anthropic's report on how researchers use Claude, those four uses make up roughly 80% of research sessions on Claude.

**Step 1.** Open claude.ai and start a new chat.

**Step 2.** Send this prompt, replacing the bracketed text with your field:

```
My field is [your field]. I am thinking about using AI for four types of work: coming up with ideas, gathering data, analyzing data, and writing.

For each one, pick a real task from my field. Here in this chat, make me a simple but granular diagram of the workflow. Suggest who does each step: me, or the AI, and label the step with what is getting done.
```

**Step 3.** Look at who does what in each workflow. Find one turn that Claude assigned to AI but that you would keep for yourself.

**Step 4.** Find one turn that Claude assigned to you but that you would be happy to hand over.

Steps 3 and 4 have no right answer. The lesson's point is that in each of the four kinds of work, AI does some things and the scientist still does others, with the work passing back and forth. The assignments in the diagram are suggestions, and you decide which steps are yours.